The oncall-setup skill in Anthropic's On-Call Kit (anthropics/oncall-kit) runs the kit's five-phase setup. A skill here is a markdown instruction file that tells Claude how to do one job. It is started by saying this in the Slack incident channel, or by typing the same in a Claude Code session opened in the repo:

```
@Claude run the oncall-setup skill
```

Each phase stops and waits for human sign-off before the next begins, and nothing activates until the final phase.